**Q: The user's Microsoft login succeeded from our office network, so Conditional Access can't be what's breaking Claude's Microsoft 365 connector, right?**

It still can be. The browser sign-in is only the first step. Claude's servers then exchange that sign-in for access tokens, and later exchange those tokens for Microsoft 365 access on the member's behalf. In Anthropic's testing, Microsoft Entra evaluates Conditional Access policies against these server-side requests as coming from Anthropic's outbound IP addresses.

Each request identifies the member and carries the device that was recorded when the member connected. It doesn't reflect the member's current device or network. A policy can therefore allow the member's own sign-in and block the connection a moment afterward, or days later.